Errors vanished from an aquarium-care advisor on `claude-fable-5` once its developer told the Claude API to discard mismatched reasoning. His code still rewrites an early message on every turn, and he wonders whether he is finished.

He is not. `prefix_mismatch_behavior: "drop_block"` (under `thinking.block_binding`, beta `thinking-binding-controls-2026-08-01`) keeps requests succeeding by dropping `thinking` blocks whose preceding conversation changed, but the edit remains. The prompt cache is invalidated from the first dropped block onward. The model can spend more output tokens working out reasoning it can no longer read, on every turn when something changes on every turn. Output quality and latency can be affected too.

The setting suits measurement, a recorded stopgap during a fix, or a planned drop such as after the app's own summary. He should run evals on his workload before relying on it, and repair the rewrite instead of masking it.